Reporting dates, drawdown deadlines and renewal dates keep arriving after a grant or contract is won, so the file should not be closed when the award is announced. All of those dates go on the calendar with lead time at the point of award. That instruction to Claude is written into the grant-rfp-writer skill, which ships in Anthropic's small-business plugin.